To learn whether new users are finding a product, the metrics-review skill in Anthropic's knowledge-work-plugins repository looks at the volume and trend of signups or trial starts, the rate at which visitors become signups, where new users come from (channel mix), and the cost per acquisition on paid channels. These are its acquisition metrics. To learn whether those users reach the value moment, it looks at the share completing the key action that predicts retention, the time from signup to activation, setup completion rate and first value moment. These are its activation metrics, and both groups belong to the L1 health indicators.